Double-counted cost in a stored copy of Claude Enterprise Analytics API data can come from merging repeated pulls. Imagine a job that saves today's cost report grouped by `product`, where some recent spend sits in a `product: null` row. After a refresh, the same spend is returned under a product such as `chat`. A merge retains the old null row next to the new one, so the total includes that spend two times. When you fetch recent days of cost or usage again, replace the rows you stored.